While testing a nightly warehouse-inventory agent, an engineer wants to create a session by hand with cURL. The command reads its credential from `ANTHROPIC_AUTH_TOKEN`, which is empty, and he doesn't know where the value comes from.

For a Claude Managed Agents (beta) session created this way, the value is an access token obtained through Workload Identity Federation, which lets a workload trade its own identity token for a Claude API access token. Getting one takes two steps:

1. Set up federation with the default scope, `workspace:developer`.
2. Exchange the workload's identity token for an access token.

He then sets `ANTHROPIC_AUTH_TOKEN` to the result, only in the shell where he runs the cURL request. The narrow placement matters because the variable takes precedence over his federation settings. The API also accepts other credentials, such as an API key.